**Full API docs or an abridged version?**

Including the complete API documentation is a sound choice for an Agent Skill, and so is adding extensive examples or a large dataset. Material like this waits on the filesystem, and context tokens are spent on it only once Claude opens it. The authoring advice that follows from this behavior is to bundle comprehensive resources, on the grounds that large files carry no context penalty until accessed.